**Q: How did the architecture of n8n's AI Workflow Builder change after launch, and which model is it tuned for?**

After launch, n8n's chat-based workflow creator evolved into a multi-agent system, in which specialized agents manage different parts of the workflow creation process. At the time of the Claude customer case study on n8n, the team's prompts were heavily tailored to Claude Sonnet 4.5. n8n had also run early experiments with a code-based approach, where Claude generates code rather than making tool calls. Those experiments showed promising results with more capable models.